`nested model access NOT OPENED` is a log message from the Claude Code self-hosted runner. The runner writes it, along with the reason, when it doesn't open nested model access for a session. Nested model access, enabled with `--nested-model-access` on Claude Code v2.1.327 or later, lets commands in a session run `claude -p` and call the model as the session's owner. Self-hosted environments are in public beta on Team and Enterprise plans.